**Fixing garbled glyphs when using Claude Code in VS Code**

Garbled characters while using Claude Code in VS Code have two suggested remedies. One is to turn off GPU acceleration for the terminal, and the other is to run this slash command:

```
/terminal-setup
```

Claude Code began offering this advice as a VS Code tip in release 2.1.161, dated June 2, 2026.